**Anthropic's two-part approach to political bias in Claude**

Anthropic addresses political bias, the favoring of one political perspective over another, in two ways. The first is how it trains Claude, and the second is how it tests Claude to see whether the training is working. Both serve a stated goal: Anthropic wants Claude to be useful to people across the political spectrum.